Rafael's logistics company reaches Claude models through a cloud provider, with nothing sitting between Claude Code and that provider. He wants Claude to run a dozen independent checks at the same time from one script, but his session reports `it only works directly with the Anthropic API`.

That reason belongs to Code Mode, the experimental Claude Code feature in which Claude writes JavaScript that makes the tool calls. A second wording, `it only works with the Anthropic API`, is handled the same way.

The fix depends on how you connect. Someone like Rafael, on a cloud provider without a gateway, updates Claude Code to v2.1.331 or later and starts a new session. A colleague who goes through a gateway follows the fix for `it isn't offered yet through a gateway or proxy`: connect directly, or turn off Code Mode if the gateway has to stay.